Claude Opus 4.5 is deprecated and retires on Jan 22, 2027. Its alias is `claude-opus-4-5` and its full ID is `claude-opus-4-5-20251101`. Claude Mythos Preview is deprecated too; it has the ID `claude-mythos-preview`, no alias, and a retirement date still to be announced. These statuses hold on the Claude API, Claude Platform on AWS, Claude Models on Google Cloud (Anthropic managed) and Microsoft Foundry.